**When `fast_supported` is required**

`fast_supported` records whether a model accepts `speed: "fast"`. It appears in an entry of `models.settings`, which changes or extends the model catalog of a self-hosted Claude Managed Agents server. A model that you add must include it, with one exception: the new ID consists of a known model's ID, then a hyphen, then more text. A neighboring field, `inference_geo_supported`, records whether the model accepts `inference_geo`.